**What happens to a file after Claude's file transfers send it**

File transfers with connectors (beta) hand a file to a connected app, which then handles it under its own terms and privacy policy, or under your organization's agreement with the app. Deleting your chat or session from Claude doesn't delete the file from the connected app. Photos and videos may include other metadata, such as the location where they were taken.